Getting answers from work conversations and enterprise knowledge while staying inside Claude is the purpose of one product on the Claude Marketplace. The listing places it in the category "AI enterprise search" and labels it "Powered by Claude." That product is Zoom Agentic Search, and the answers it returns are described as grounded in the user's conversations and enterprise knowledge.